A device that has the agency's configuration profile, but whose user hasn't signed in to Claude for Government, will not look for a newer Claude Desktop build, even though automatic updates are on. Waiting doesn't help; the check begins only after the user signs in. To update the machine earlier, IT must deploy the new version itself. This behavior applies to Claude Desktop 18.35363.0 and later versions.